**Q: Our company wiki is thick with internal codenames and invented jargon that no public model has seen. What should I ask embedding vendors about?**

Ask about customization. In the context of choosing an embeddings provider, that means either continued training of a model on your private data or specialization of a model for a very specific domain. Both can improve performance on unique vocabularies, and a wiki full of in-house codenames is that kind of vocabulary.

Raise the question while you compare providers for your Claude Platform app, since Anthropic has no embedding model of its own and you will be choosing an outside vendor. Customization sits beside two other factors worth weighing: the size and domain relevance of the training dataset, and inference performance.